**Q: Could you walk me through the order of events? I keep seeing "refusal", then "fallback", then something about credit, and I can't tell what leads to what.**

Start with the refusal: on Claude Platform it is the response you get when a request is refused. Fallback comes next and lets a different model take over that same request, either server-side through the `fallbacks` request field or client-side through SDK middleware. Fallback credit is the third piece. A retry redeems it by using the credit token of a refusal, subject to conditions on when a refusal has such a token and on what the retry must match. So fallback and fallback credit both trace back to a refusal: one concerns which model continues the work, the other concerns redeeming the token.